**Plugins and skills in Claude Code 2.1.275**

Claude Code, Anthropic's agentic coding tool, made four changes in version 2.1.275 to how plugins and skills reach a session.

The first concerns the claude.ai account. Skills and plugins that a user has enabled on that account are now synced to terminal sessions signed in with it. Each kind has its own opt-out: `syncClaudeAiSkills: false` for skills and `syncClaudeAiPlugins: false` for plugins. The synced skills sit in an account-skills folder, and editing a file there does not update the account. When the Write or Edit tool touches such a file, its result now states that the change is not saved to the account and explains how to save it.

The second is a new form of the install command, which names a marketplace as the place to get the plugin from:

```
/plugin install <plugin> --marketplace <source>
```

Before installing the plugin, Claude Code offers to add that marketplace.

The third applies to plugins installed from an npm source. They are now fetched with `npm pack --ignore-scripts` and integrity-verified. As a result, a package's install scripts no longer run.

The fourth separates two sets of plugins: those enabled on the claude.ai account and those installed locally with `/plugin`. The `ListPlugins` tool covers only the first set, and version 2.1.275 improved its description so that Claude knows the tool lists account-enabled plugins and not local installs.